Running a custom tool and asking the user for approval are both awaited operations in the reference custom tool loop for Claude Managed Agents in Python. The loop uses `asyncio` and `AsyncAnthropic`, and it invokes the developer's code with `await`, as in `await call_tool(call.name, call.input)`. The developer therefore defines both functions as `async`: `call_tool` for execution and `approved_by_user` for approval.